To write down in code which information a Claude legal summary should cover, a developer can use plain strings, one per category, with the finer points listed in parentheses after the category name. Collected in a Python list, they form a pattern in which the variable is called `details_to_extract`. These entries are meant for a sublease agreement:

```python
details_to_extract = [
    "Parties involved (sublessor, sublessee, and original lessor)",
    "Responsibilities (utilities, maintenance, and repairs)",
    "Special provisions (furniture, parking, and subletting restrictions)",
]
```